**A question about batching:** To save calls I pack as many IDs as I can into `project_ids[]` on the Claude Compliance API remote session list. It worked for small batches, and now I get a 400 about too many sessions. What's the ceiling?

**Answer:** It is 5,000 sessions, added up across every project named in the request. When the projects together hold more than that, `GET /v1/compliance/apps/sessions/remote` returns a 400 `invalid_request_error` that begins `The projects in project_ids[] have too many sessions to list by project.`

Smaller batches are one fix. That can't help when the request names a single project, and in that case the message's second sentence starts with `List without project_ids[]`. You then match on each session's `claude_project_id`, knowing that the list without the filter leaves out some sessions.